**The `--enable-auto-mode` flag**

`--enable-auto-mode` enables auto mode, the Claude Code permissions mode in which Claude makes permission decisions on the user's behalf. Per Anthropic's March 24, 2026 instructions, a developer runs the command below and then cycles to auto mode with Shift+Tab.

```
claude --enable-auto-mode
```

On Desktop and in the VS Code extension the steps differ: first toggle auto mode on in Settings -> Claude Code, then select it from the permission mode drop-down in a session.